**Q: I finally got my inbox cleanup prompt working in Claude in Chrome. Do I have to retype the whole thing next month?**

No. Once the prompt works well, ask Claude to save it as a skill. The next time you want to run the cleanup, type "/" and select the saved skill instead of writing the prompt out again.

The method differs if you still have the classic side panel in Claude in Chrome. There, you click the shortcut icon below the prompt, which saves it as a shortcut. Either way, settle the wording first, including what to flag and what to leave alone, so that the version you save is the one that gives good results.